A re-rendered system prompt invalidates earlier reasoning on Claude API models with preserved thinking, such as Claude Fable 5.2, and a diff of captured requests can describe that edit in the same terms the API uses: `kind=system_changed; pattern=system_rerendered; sections=system; changed_validated=system.0`. Shared wording does not make the description authoritative. The second field is inferred by a script, so trust the header that the API itself returns whenever the two conflict. This four-field string is the mismatch verdict of `prefix_diff.py`, a Python tool.